Is bulk, asynchronous processing of Claude requests within HIPAA coverage? No. Sending Messages requests as a batch means using the Message Batches API, and its endpoint, `/v1/messages/batches`, is not eligible for HIPAA, the Health Insurance Portability and Accountability Act. That is one of two data handling limits on batch processing; the other is ineligibility for zero data retention, which follows from its 29-day retention and asynchronous storage.